**Glossary for readers of the Compliance API Activity Feed**

These terms come up when you work with `GET /v1/compliance/activities` under a parent organization that has linked organizations.

**Original.** The single record that the feed keeps for the parent organization when someone signs in, signs out, or changes certain settings. One exception applies: when a setting was changed from a particular organization's settings page, the original sits with that organization, which gets no copy.

**Copy.** An extra record made for a linked organization that an original applies to, readable with a key restricted to that organization. It is identified separately, with an `id` of its own, and its `organization_id` points to the organization that received it.

**Recipients of a copy.** These depend on the event. A successful sign-in or a sign-out is copied to the organizations the member belongs to. A failed sign-in is matched by email address and copied to the organizations of the member who has that address. A security setting change is copied to all organizations the setting covers.

**Account-level activity.** An event that belongs to a member's account rather than to an organization, so `organization_id` is `null`. It is recorded only for members on a domain the parent organization has verified. Three types are both account-level and copied: `magic_link_login_succeeded`, `social_login_succeeded`, and `user_logged_out`.

**SSO sign-in activity.** Any `sso_login_*` type. None of them counts as account-level, yet `sso_login_succeeded` and `sso_login_failed` are among the copied types.

**MIP label.** A Microsoft Purview sensitivity label. When members upload files to a chat or a project, the feed shows the labels of those files.